**Which groups must stay when I shrink the groups claim?**

*To stop `431` errors on our Claude apps gateway, I'm making our identity provider send fewer groups. Keeping the sign-in group is enough, right?*

No. Six settings depend on group names, so keep every group that any of them names:

- `oidc.allowed_groups` decides who can sign in.
- `admin.admin_groups` decides who can call the admin API with their gateway session.
- `match.groups` in `managed.policies` decides which policy applies to a developer.
- `groups` on an upstream decides which upstreams serve a developer.
- `rbac_group` spend caps decide which group caps apply to a developer.
- `attributionProject` in Claude Code settings names the group that each developer's spend is logged under.